How do two W3C propagators get registered together for the Anthropic TypeScript SDK? The OpenTelemetry setup wraps them in a single object and passes that object to `propagation.setGlobalPropagator`. One propagator covers trace context, the other covers baggage, and the wrapper that holds both is `CompositePropagator`. All three classes live in `@opentelemetry/core`.

```typescript
import {
  CompositePropagator,
  W3CBaggagePropagator,
  W3CTraceContextPropagator,
} from "@opentelemetry/core";

propagation.setGlobalPropagator(
  new CompositePropagator({
    propagators: [new W3CTraceContextPropagator(), new W3CBaggagePropagator()],
  }),
);
```